**Weren't Anthropic's Workspaces limited to a select group of customers at launch? And how would I start using one?**

They weren't limited that way. At their launch on September 10, 2024, Workspaces were made available to all Anthropic API users in the Anthropic API Console. Workspaces are unique environments for organizing resources, streamlining access controls, and setting custom spend and rate limits. To get started, Anthropic's launch instructions were to create a Workspace with a workspace-scoped API key. For more depth, Anthropic pointed developers to the detailed guides in its Help Center.